A junior investment banker has spent an afternoon describing, in long paragraphs, how deal-log entries should be phrased, yet the results still miss the house style. Some formats are easier to show than to explain. For skills where output quality depends on seeing examples, the skill-creator skill's output-patterns.md reference, found in the financial-analysis plugin of anthropics/financial-services on GitHub, describes the Examples Pattern. It consists of placing input/output pairs in the skill: each pair shows a sample input and the output that should come from it. The reference's own illustration labels them "Example 1" and "Example 2", each with an "Input:" line and an "Output:" block. He can take a few raw notes, write the finished entry for each, and add those pairs to his skill in the same layout.